**The Verification Portal tells me “You have view-only access here” and there's no Link account button. I do get the button in our other organization, so I'll link from there and move it over later. Fine?**

Avoid that. You can't move the link yourself afterward, so switching organizations just to get the button leaves the cloud account attached where you didn't want it.

With view-only access, Anthropic's Verification Portal doesn't show you **Link account** on that page at all. The person who can do the linking is an admin of all the organizations that are linked to yours in the portal, so ask someone in that position. Contacting Anthropic support is your other option.